**Where the unloaded-comment message shows up**

The unloaded-comment message, "This attestation may have a comment that couldn't be loaded.", is displayed in two places on claude.ai's Security posture page: on the attestation itself and in the dialog box. While it shows in the dialog box, **Attest** cannot be clicked. Start by reloading the page and trying once more. Leave the attestation in place, because clearing it is the wrong response to this message.